Bluenote built three types of specialized agents using Claude for its life sciences clients, according to Anthropic's case study on the company. Document processing agents extract key information from scientific documents. Technical documentation agents create regulatory documents with proper citations. Multi-step workflow agents automate complex processes from start to finish.